`evaluated_permission: "ask"` on a Claude Managed Agents `agent.custom_tool_use` event means the client must get a decision before running the custom tool. It reports the decision in a `user.tool_confirmation` event. Only an approved call is then run and answered with a separate `user.custom_tool_result`. You write `approvedByUser` and `callTool` in this TypeScript (beta namespace) example:

```typescript
const approved = await approvedByUser(event.name, event.input);
await client.beta.sessions.events.send(session.id, {
  events: [{
    type: "user.tool_confirmation",
    tool_use_id: event.id,
    result: approved ? "allow" : "deny",
  }],
});
if (approved) {
  await client.beta.sessions.events.send(session.id, {
    events: [{
      type: "user.custom_tool_result",
      custom_tool_use_id: event.id,
      content: [{ type: "text", text: await callTool(event.name, event.input) }],
    }],
  });
}
```